**Q: I'm adding keyword search next to my embeddings by following Anthropic's contextual retrieval notebook. How does it talk to Elasticsearch from Python?**

A small Python class named `ElasticsearchBM25` handles it in the Claude Cookbook guide "Enhancing RAG with contextual retrieval" (published September 13, 2024). It implements Contextual BM25, meaning BM25 keyword ranking over each chunk plus the context generated for that chunk. The class connects to a local server on port 9200, names its index `"contextual_bm25_index"` unless you pass another name, and creates the index when you instantiate it:

```python
from elasticsearch import Elasticsearch
from elasticsearch.helpers import bulk

class ElasticsearchBM25:
    def __init__(self, index_name: str = "contextual_bm25_index"):
        self.es_client = Elasticsearch("http://localhost:9200")
        self.index_name = index_name
        self.create_index()
```

Since the constructor calls `create_index()` immediately, Elasticsearch has to be running locally first.